During the lunch rush, a restaurant ordering kiosk that calls the Claude API hangs far past its response target, though it is quick the rest of the day. The logs show 429 responses, the rate-limit error, followed by retries. Prompt changes won't address this, because the time goes to the client retrying. Two things need attention. First, the SDK client has timeout and retry settings, and they should be checked against the kiosk's latency target so that a stalled or retried call doesn't outlast it. Second, the application should keep rate-limit headroom, meaning normal and peak traffic stay below the limits, so that 429 retries don't become the tail, the slowest share of tasks. Both steps bound the worst cases, so their effect is judged there.